**Q: Half our Claude API keys have names like "test2". Can I relabel them from a Python script, and is disabling one a different call?**

A single Admin API method does both jobs. `client.organization.api_keys.update` takes the key's ID, which starts with `apikey_`. The `name` argument renames the key, and `status="inactive"` deactivates it. This call does both at once:

```python
client = anthropic.Anthropic()

api_key = client.organization.api_keys.update(
    "apikey_01Rj2N8SVvo6BePZj99NhmiT", status="inactive", name="New Key Name"
)

print(f"id: {api_key.id}")
print(f"name: {api_key.name}")
print(f"status: {api_key.status}")
```

The response is the key itself, so its `id`, `name` and `status` let you confirm the change. To collect the IDs first, iterate over `client.organization.api_keys.list`, whose results show the same three fields for each key.